**Can I work out our total Claude spend, Priority Tier included, by summing the analytics cost endpoint?**

Not if you have a Priority Tier commitment. In the Usage and Cost Analytics API (beta), requests covered by that commitment add zero token cost on `/v1/organizations/analytics/cost`, and the commitment fee is absent from the analytics data entirely. A sum of `/cost` therefore leaves out what you pay for the commitment.

The traffic itself is visible. Those requests show up on `/v1/organizations/analytics/usage` with `service_tier: "priority"`, so grouping usage by `service_tier` tells you how many tokens and requests ran under the commitment. For the amounts you're billed, go to the invoice.